**How-to: Working the way Deepgram engineers work in Claude Code**

Deepgram, the speech-model company, runs its default engineering loop through Claude Code. These steps follow the practice that Anthropic's Deepgram case study describes.

**Step 1: Keep the setup small.** Deepgram's whole arrangement runs on a `CLAUDE.md` file and a few slash commands. Kris Efland, the company's VP of Engineering, gave the reason: "A tight setup beats elaborate configs all day long."

**Step 2: Connect the systems that engineers already use.** Claude Code links over the Model Context Protocol (MCP) to tools such as Slack, Asana, GitHub and Grafana.

**Step 3: Plan before executing.** Start in plan mode and iterate until the plan is right. After that, let Claude execute the work and verify it.

**Step 4: Send the code through review.** Code review at Deepgram runs through Claude, on rubrics that encode where each project sits in its lifecycle. Claude has explicit instruction not to block on nits and to stay alert to security issues.

**Step 5: Turn reusable solutions into skills.** Once a solution proves reusable, it becomes a `SKILL.md` file in the shared `deepgram/agents` repository, where the whole company can use and improve it.

**Step 6: Handle non-coding work the same way.** Slack messages at Deepgram become Asana tickets or incident investigations. Claude also runs in the company's Slack, where it provides ambient briefings and standup recall.